Missing exports do not cancel the morning report. If one production line's file is absent, the available data is reported and the absent piece is named. If last night's export never arrived, the run still goes ahead, flags the gap where it will be seen, stores the day as `data_complete: false`, leaves a gap in the trend, and does not quietly substitute the previous day's numbers. Claude follows these rules under `morning-plant-pulse`, the overnight skill in the Claude for Manufacturing plugin.